**I figured `system.message` events would carry over when we moved agents to a newer model on our self-hosted Claude Managed Agents server. Are they on automatically, at least when we use the Claude API directly?**

No. For a model that's newer than your server's release, `system.message` events are off by default. That default holds under every `inference.provider` value: `anthropic`, `bedrock`, `vertex`, `foundry`, and `gateway`. Sending model calls straight to the Claude API doesn't change it.

The related setting is `system_message_supported`, which belongs to a model entry in the server's settings. Review that setting before you turn the events on for the newer model, and restart your servers if you change it.